Trust on two fronts was the hardest problem in building an AI coach for a weight management program, according to Anthropic's customer case study. One front was the participants, who would need to feel able to rely on the coach in sensitive conversations; persona and safety design addressed that. The other was the clinical team, which had to be confident enough to let participants use it; the evaluation won that confidence. The coach in question is Wonda, built on Claude by Wondr Health and the engineering firm Blank Metal.